**`↑` to recover unsent input**

`↑` at a session's prompt brings back text that was dropped when a Claude Code session moved to the background with `←`. A prompt or `!` shell command you enter as the session moves, or a prompt still waiting on hooks, stops or isn't sent. To send it again, open the session from agent view (the research-preview session list) and press `↑` at its prompt to restore the text.